**I can fetch the version record, so why can't I read its files?**

*I review plugin contents before we promote them in Claude Enterprise. The Plugins API returns the version fine, though its description is null, but the download is refused.*

That combination points to an unavailable customer-managed encryption key. In organizations that use one, a version's files are encrypted with it, so the download depends on the key:

```
GET /v1/organizations/plugins/{plugin_id}/versions/{version}/content
```

Without the key, this returns `400` with `cmek_key_disabled` or `cmek_key_network_blocked`, and `503` is possible too. Reading the same version normally still succeeds, with `display_name`, `description`, `manifest_version`, `release_notes`, and `components` as `null`. Your review has to wait until the key is restored. Promotion waits as well, since served-version changes are refused during the outage.